Priya runs a small design studio and has a twelve-page agreement from a hosting company sitting in her inbox. She has read it twice, and she still cannot tell which paragraphs are routine and which ones could cost her money in a year.

Claude fits this job, because it understands contract terms and their business implications and can read a contract like a legal team would. It does three things with an agreement: it flags risks, it suggests protective edits, and it explains the implications in plain English. Proposed edits marked on a contract are called redlines.

Priya uploads the agreement to Claude, describes her studio and the parts that worry her, and asks Claude to review the contract and protect her from surprises. Claude breaks down what matters, spots issues, and helps her decide what to push back on before she signs.